# Checklist: refunding or leaving a Claude subscription bought on iOS

A plan paid for on Claude for iOS is an Apple App Store purchase. Apple processed the payment, so Apple alone reviews and issues refunds, at its own discretion. Writing to Claude's Support team won't produce a refund, because Support can't access or refund App Store charges.

**To ask Apple for a refund**

- [ ] Go to reportaproblem.apple.com and sign in with the Apple Account you used to buy the subscription.
- [ ] Tap or click "I'd like to," then choose "Request a refund."
- [ ] Choose the reason for the request and click "Next."
- [ ] Select your Claude subscription and click "Submit."
- [ ] Wait for Apple to notify you of its decision, or return to reportaproblem.apple.com at any time to check the status.

**To stop future charges**

- [ ] Cancel the subscription as a separate step. A refund request does not cancel it.

**To move to a Claude Team plan**

An in-place upgrade to Team isn't available if you signed up for Pro, Max, or Ultra through the Apple App Store. The order of steps matters:

- [ ] Cancel the iOS subscription through your Apple ID settings first.
- [ ] Start the Team upgrade after that.
- [ ] Request any refund for the App Store subscription from Apple directly, using the steps above.